**Does launch-watcher in the Product Legal plugin only check for launches when I ask it to?**

No, it runs daily. In the Product Legal plugin from the Claude marketplace, launch-watcher monitors the launch tracker, either Jira or Linear, for upcoming launches that likely need legal review. It flags those launches before product counsel gets surprised by them. Asking is also possible: launch-watcher can be triggered with a phrase such as "what launches are coming". Its role is to monitor and flag, while the plugin's launch-review skill is the one that performs a full launch review.